**Is there any Claude model with preserved thinking no matter which vendor procurement ends up choosing?**

There are three: Claude Opus 5.5, Claude Sonnet 5.5, and Claude Haiku 5.5. Preserved thinking decides whether a model can use the thinking blocks you return from earlier turns, and these three models have it in the Messages API on every listed platform:

- Claude API
- Amazon Bedrock and Amazon Bedrock (bedrock-runtime)
- Claude Platform on AWS
- Claude Models on Google Cloud, both Anthropic managed and Google managed
- Microsoft Foundry, hosted on Anthropic or hosted on Azure

That full coverage applies to the Messages API. For Managed Agents, only the Claude API, Claude Platform on AWS, and the Anthropic managed Google Cloud offering list preserved thinking.